**Why changing case or separators does not evade the name check**

A personally installed Claude Code plugin cannot register a tool under an organization server's name by altering letter case, swapping separators, or splitting the name between plugin and tool. A tool whose own name folds to nothing is refused as well. These refusals follow from folding, which compares names the way a model reads them: characters other than letters, digits, `-` and `_` turn into `_`, case is lowered, and runs of `-` and `_` collapse to a single `_`. Seated plugins count in composed and decomposed spellings. The sec-default mod applies this comparison at `tool.register`.